**Q: Are there real numbers on what tool clearing or compaction saves on the Claude API? I need more than "it's cheaper."**

The Claude Cookbook's cost optimization guide, published August 9, 2026, measured both on an agent loop that handled three claims in one conversation with prompt caching on. An early tool call returned a claims ledger of roughly 135K tokens that stayed in context.

- Unmanaged context cost $1.7945.
- Tool use clearing (`clear_tool_uses_20250919`, which drops older tool results) at a 150K trigger cost $1.5722, 12% cheaper.
- Server-side compaction (`compact_20260112`, which summarizes older turns) at the default 150K trigger cost $1.5114, 16% cheaper.

Both edits, run through the beta endpoint, cut the context from about 150K tokens to about 15K when they fired. These figures describe that one workload.